**The JSON schema as a contract between code and Claude**

A tool's JSON schema acts as a contract between the developer's code and Claude. With Claude on Amazon Bedrock, the schema ensures that when Claude decides to use the tool, it knows exactly what information to provide and in what format. Tool use, in which Claude draws on functions that the developer has written, is made reliable and effective by this clear communication.